**New to the Claude API. I haven't picked any tier or plan for my requests, so how do they get treated?**

With no Priority Tier capacity commitment, they run on the standard tier, which is the default service tier for all Claude API requests. You don't need to set anything to get it.

On the standard tier, the API prioritizes your requests alongside all other requests, and availability is best-effort. Standard is intended for everyday use cases, whether you're piloting or scaling.

Service tiers are a legacy feature. The higher-priority option, Priority Tier, is open only to organizations with an existing capacity commitment, and those commitments are no longer available for purchase.